# Why async tools raise the stakes for prompt injection

Async tools on the Claude Messages API let an application answer a slow tool call at once with a `tool_result` whose `status` is `"running"`, then send a second `tool_result` for the same call later. That second block is a late result. Claude keeps working in the meantime, so many messages can sit between a call and its outcome. The distance gives an attacker a better chance of passing off fake text as the tool's result.

The underlying attack is indirect prompt injection, and it is possible with any tool, async or not. Tools often return text that the developer doesn't control: a support ticket, an email, a build log, a fetched web page. Someone who can influence that text might plant instructions in it that try to redirect Claude.

Async calls add a specific variant. Suppose `run_tests` is still running and Claude calls a second tool that reads a ticket. If the ticket contains text that resembles a test report, Claude sometimes takes it for the real result of `run_tests`. The API has no way to prevent this, so the application has to be designed with it in mind.

One consequence is that no category of tool output earns trust. First results are untrusted, late results are untrusted, and so is whatever any other tool returns during a running call. Where the output is placed matters too. It goes inside `tool_result` blocks. It doesn't belong in a `system` prompt or in a plain user `text` block.